Claude-powered artifacts, apps built in the Claude app that call Claude through an API, bill usage to the person using them. According to Anthropic's July 25, 2025 article, when someone uses such an app, their API usage counts against their own subscription and not the creator's. The creator therefore pays nothing for the usage that other people generate in the shared app.